Several engineers at a manufacturing firm appear in Claude's admin settings, yet their Microsoft sign-in to Claude fails. Ravi, who supports them on the company's Enterprise plan, wants to know where to look first.

The email attributes are the likeliest cause. When Claude uses Microsoft Entra ID for both single sign-on (SSO) and SCIM provisioning, the attribute behind the SCIM email and the one behind the SSO email claim must be identical. Mismatches are the most common cause of login failures.

Ravi compares two places in the Claude application in Entra: the email claim under **Single sign-on → SAML → Attributes & Claims**, and the email attribute under **Mappings** in Provisioning. Both should point to one field, typically `user.mail`. SCIM exists only on Enterprise plans and eligible Console organizations. The article "Microsoft Entra ID SSO/SCIM email mismatch" covers troubleshooting.